Mind the casing when matching Claude's tool calls to a browser driver in the Anthropic TypeScript SDK. A `tool_use` block in the response keeps a snake_case field, while the beta browser toolset driver exposes a camelCase property. A hand-written loop puts one on each side of the comparison:

```typescript
response.content.filter((block): block is Anthropic.Beta.BetaToolUseBlock => block.type === "tool_use" && block.toolset_name === browser.toolsetName)
```

The block side reads `block.toolset_name`, and the driver side reads `browser.toolsetName`.